Append-only history is the working rule for Claude models with preserved thinking, the feature that determines which returned thinking blocks (reasoning from earlier turns) a model can use. It has three parts. Assistant turns go back to the Claude API exactly as the API returned them. New content is placed only at the end. The `system` prompt, `tools` and earlier messages are left as they were. Breaking the rule invalidates blocks and can bring a 400 error.